Anthropic's newer prompt injection evaluation for Claude in Chrome uses stronger attacks sourced by professional red-teamers. In results reported on August 26, 2026, attacks that reached the model succeeded 17.6% of the time against Claude Opus 4.5 and 3.8% of the time against Claude Opus 5, before any additional safeguards. With the strongest safeguards available in November 2025, attacks against Opus 4.5 running with probes, which scan web content for likely injections, succeeded 16.7% of the time.